Leila is building a usage dashboard for her platform team and wants separate counts for the team's own slash commands and for prompts supplied by MCP servers. Her prototype splits the raw typed line on spaces and guesses the origin from the name.

Claude Code's `UserPromptExpansion` hook, which runs when a typed command expands into a prompt, hands her those details already separated. Besides the common input fields that hooks share, it receives `expansion_type`, `command_name`, `command_args`, `command_source`, and the `prompt` string.

For her split, `expansion_type` is the field to read. Its value is `slash_command` for skills and custom commands, and `mcp_prompt` for MCP server prompts. The name and arguments come from `command_name` and `command_args`, so the string parsing can go. A command hook reads this JSON from stdin, and an HTTP hook receives it as the POST request body.